**Cost of a progress update in the Claude API**

A progress update is a `tool_result` block with `"status": "running"` that an application sends while an async tool call is still doing its work. Every update costs one request to the Claude API and one response from Claude. For that reason, an application should not send each line of output as it appears. It should gather whatever arrives between two requests and deliver it as a single block.